**Q: Claude "called" `create_calendar_event`, I can see it in the response, but my calendar is empty. Where did the event go?**

It was never created, because the API doesn't execute that tool. For a tool like `create_calendar_event` that you define in the `tools` array of a Claude API request, your own code does the work. The `tool_use` block tells you which tool to run and with what `input`, and `stop_reason: "tool_use"` means Claude is waiting for the result.

Take `tool_use.input`, call your calendar API with it, and send the outcome back in a `tool_result` block whose `tool_use_id` matches the call's `id`. If you copied Anthropic's single-tool Python example, note that it hardcodes the result to stay self-contained:

```python
result = {"event_id": "evt_123", "status": "created"}
```

Replace that line with your real calendar call.